**Q: There seem to be two "enabled" flags on MCP auth change events. Which is which?**

The `mcp_server_managed_auth_updated` activity in Anthropic's Compliance API has two optional booleans, and both describe the state after the change.

`managed_auth_enabled` says whether enterprise managed authorization (auto-connect) is enabled for the MCP server. When it is, members whose role permits it are authorized with an identity assertion issued on their behalf, and `managed_auth_mode` says who issues that assertion.

`individual_auth_enabled` says whether members may authorize the server individually, through their own sign-in and consent.

Both are null when the server has no managed authorization settings after the change.